**Showing Claude what each part of a prompt is**

A prompt built on Claude Platform often holds more than one kind of content: your instructions, plus a document that Claude is meant to read. To help Claude tell those parts apart, you can mark each one with a label written in angle brackets. An online shop might label the text of its updated returns policy `<new_policy>`. These angle-bracket labels are called XML tags.